**Q: commercial-legal plugin: commands to refresh the setup?**

The cold-start-interview skill, which sets up the commercial-legal plugin in Anthropic's claude-for-legal GitHub repository, accepts three flags for later changes:

```
/commercial-legal:cold-start-interview --check-integrations
/commercial-legal:cold-start-interview --redo
/commercial-legal:cold-start-interview --side sales
/commercial-legal:cold-start-interview --side purchasing
```

With `--check-integrations`, the skill re-checks which integrations are available and updates their status without interviewing you again. Passing `--redo` re-runs the interview, and the skill shows a diff before overwriting your practice profile, the document that holds your team's answers. The `--side` flag builds one half of the playbook, your set of contract positions, when that half is not yet configured: `sales` for deals where your company is the vendor and `purchasing` for deals where it is the customer.